A conversation left untouched for 14 days is, by default, moved to a separate group in the session lists of the Claude Code extension for VS Code. When a saved conversation seems to be missing from Session history or the sessions list, disable any active filters, go to the bottom of either list, and expand the group named **Archived sessions**.